**Q: Zoom raw audio and video in Swift on a Mac. Where do I start?**

Start with the raw data controller, which you get from `ZoomSDK.shared().getRawDataController()`. That is the macOS approach in the Raw Recording guide of the Zoom plugin, a partner-built plugin in Anthropic's knowledge-work-plugins repository. Calling `subscribeAudioRawData` on the controller delivers PCM audio, which you read with `getBuffer()` and `getBufferLen()`. Calling `subscribeVideoRawData(forUser: userId)` delivers YUV video frames for the user you name.

```swift
let rawDataCtrl = ZoomSDK.shared().getRawDataController()

rawDataCtrl?.subscribeAudioRawData { audioData in
    // Process PCM audio
    let buffer = audioData.getBuffer()
    let length = audioData.getBufferLen()
}

rawDataCtrl?.subscribeVideoRawData(forUser: userId) { videoData in
    // Process YUV frames
    let width = videoData.getStreamWidth()
    let height = videoData.getStreamHeight()
}
```